**How a Claude Managed Agent remembers a returning user**

Without memory, most agents begin every conversation from scratch. Claude Managed Agents addresses this with memory stores, which are part of its public beta, so the API may change before general availability. A memory store is a collection of files that persists between sessions. Once attached, it appears inside the agent's environment at `/mnt/memory/{store-name}`, where Claude uses its standard file tools.

Building an agent that remembers people involves four steps. The application creates a store for the customer, attaches it to each session through the `resources` list, lets Claude read and write files under `/mnt/memory/` as it learns, and inspects those files through the Memory API. To find the right store on a later visit, the application can map its own user IDs to memory store IDs.

In the Anthropic Python SDK, an attachment is one dictionary in `resources`:

```python
memory_resource = {
    "type": "memory_store",
    "memory_store_id": store.id,
    "access": "read_write",
    "instructions": "This customer's personal preferences.",
}
```

The `access` value is `"read_write"` or `"read_only"`. One session accepts as many as eight stores, and the access level is set separately for each.

Continuity comes from giving a brand new session the same store. A Claude Cookbook shopping assistant published on April 24, 2026, with `claude-sonnet-4-6` as its default model, demonstrated this. On a first visit the customer mentioned vegan leather, earth tones and a budget under $200. In a second session the customer only asked for a work bag. The agent read `/mnt/memory/shopper-preferences/` before it answered, then proposed vegan-leather bags in earth tones within that budget.